A workforce center counselor is deciding whether to tell her caregiver clients about an AI advice tool, and she wants evidence that people who tried it did anything differently. Anthropic's case study on the National Domestic Workers Alliance reports results from a beta of Ask Aya, the organization's support tool built on Claude. The beta included 35 English- and Spanish-speaking domestic workers. Of them, 93% applied the advice Ask Aya gave, and 25% negotiated an increase in their pay. In addition, 61% said they felt more influence over their pay, and 50% felt more prepared to resolve conflicts with an employer. When she passes these figures on, the counselor should mention that they come from that 35-person beta group.